A recipe assistant trims its tool list between requests and sometimes skips results for pantry lookups that returned nothing. Now it gets 400 errors, starting after a response where Claude asked for a web search and a pantry lookup together.

In the Claude Messages API, such a mixed `tool_use` response leaves the server tool (web search) waiting while your code runs the client tool. These follow-up mistakes fail with a 400 `invalid_request_error`:

- `tools` no longer defines the waiting tool. For web search, the message includes "but no `web_search` tool was provided". Other server tools show different names.
- A `tool_result` block is missing, or text or other content comes before the `tool_result` blocks. The message includes "`tool_use` ids were found without `tool_result` blocks immediately after".

The fix is to resend the same `tools` array and a user message holding only `tool_result` blocks, one for each client `tool_use` block.